Even though a connector URL like `https://docs.abc123.tunnel.anthropic.com/mcp` begins with `https://`, the final hop of a Claude Enterprise MCP tunnel can be unencrypted. TLS covers every request from Anthropic as far as the proxy in the customer's network. From the proxy onward to the Model Context Protocol (MCP) server, the internal URL configured for that server matters. The hop goes without encryption when the server's route uses an `http://` URL.